"The path to an AI-native SDLC: where and how to start" is an Anthropic article dated December 17, 2026, by Louis Claxton, Reshmi Krishna and Bernard Park. For the Plan stage of the software development lifecycle, it suggests three levels. At Crawl, a product owner drafts a PRD with Claude. At Walk, a person asks Claude to draft `intent.md` with a governed skill, and the product owner accepts or closes it. At Run, the product organization distributes its definition of an intent as a plugin, Claude drafts `intent.md` automatically, and the file is merged into the git feature branch as Claude Code's source of truth.